**Odd one: a teammate made a test tool call through our Claude Enterprise MCP tunnel before lunch. I ran the log check on the Docker Compose host afterward and got nothing back. Broken?**

Not necessarily, because the check only looks at a short window. The command is:

```bash
docker compose logs --since 2m mcp-proxy | grep "request completed"
```

`--since 2m` limits the output to the last 2 minutes of the log from `mcp-proxy`, the tunnel stack's proxy, so a call made before lunch has already dropped out of view. Have your teammate ask Claude to use one of the connector's tools again, and run the command within 2 minutes of that call.